**What goes in `repository_id` and `repository_owner_id`?**

*For a GitHub Actions `anthropic_federation_rule`, I put in my repo name and org name. Is that what those claims expect?*

They expect IDs, not names. In a federation rule managed by the Anthropic Terraform provider, which lets GitHub Actions workflows authenticate to the Claude API, both claims are strings that hold numeric IDs: one for the repository and one for its owner. The GitHub CLI finds both:

```bash
gh api repos/example-org/research-agents --jq '.id, .owner.id'
```

Replace `example-org/research-agents` with your repository's full name. The repository's ID prints first and the owner's ID second. Declare Terraform variables such as `github_repository_id` and `github_repository_owner_id` as strings, set them to those values, and reference them in the rule's `match.claims`.